`"max_tokens"` as the `stop_reason` marks a failed attempt when Claude Sonnet 5.5 answers through structured outputs, the Claude API feature that returns schema-matched JSON. Retry the request, and do so even if the text you received parses as valid JSON. The usual background is thinking that continued until the token limit. Claude Sonnet 5.5 does this occasionally at `low` and `medium` effort; from `high` upward it almost never happens.